**Anthropic's privacy safeguards during data collection**

Anthropic's data-collection safeguards are steps meant to minimize the privacy impact on individuals of training Claude. The company operates under strict policies and guidelines, and two examples are that it does not access password-protected pages and does not bypass CAPTCHA controls. For licensed material, Anthropic undertakes due diligence on the data. These measures exist alongside the possibility that training data still incidentally includes personal data.